**Briefing: the "Claude for Investing Teams" webinar**

**What it is.** "Claude for Investing Teams" is an Anthropic webinar that is available on demand. It starts from the premise that investing runs on documents, and it names six kinds: CIMs (confidential information memorandums), data rooms, filings, models, memos and LP letters, which are letters to a fund's limited partners. The session shows investment professionals at private-markets firms how Claude handles that work in practice, across the workflows that deal teams run every day.

**What it demonstrates.** The presenters walk live through four workflows:

1. Deal screening
2. Diligence
3. Portfolio monitoring
4. Reporting

The tools used for these walkthroughs are Claude Cowork and the Office Agents for Excel, PowerPoint, Word and Outlook.

**Who it is for.** Anthropic addresses the webinar to four groups at private-markets firms: deal teams, analysts, portfolio operations, and IR (investor relations) professionals. Two levels of experience are in scope, namely people who are just getting started with Claude and people who are looking to scale it across their team. Anthropic says that viewers in either position will leave with "a concrete picture of what works and where to begin."

**Who speaks.** The featured speakers are Peter Nolan, Head of Asset & Wealth Management at Anthropic; Jonathan Kim, Asset & Wealth Management GTM at Anthropic; and Victoria Yeow, Private Equity Principal at Apollo.